# Accepted and Rejected Ways to Register a Tool in MCP TypeScript SDK v1

The Node/TypeScript guide in Anthropic's mcp-builder skill draws firm lines around tool registration for MCP (Model Context Protocol) servers that already depend on v1 of `@modelcontextprotocol/sdk`. The table compares what it asks for with what it rejects.

| Topic | Accepted | Rejected |
|---|---|---|
| Registration API | `server.registerTool()`, `server.registerResource()`, `server.registerPrompt()` | `server.tool()`, `server.setRequestHandler(ListToolsRequestSchema, ...)`, manual handler registration |
| Tool name | `slack_send_message`, `github_create_issue`, `asana_list_tasks` | `send_message`, `create_issue`, `list_tasks` |
| Description | An explicit `description` field | Relying on JSDoc comments, which are not automatically extracted |
| `inputSchema` | A Zod schema object | A JSON schema |

The APIs in the rejected column are deprecated. The guide prefers the `register*` methods for their better type safety and automatic schema handling. The bare tool names are rejected because leaving out the service invites naming conflicts. Names should also be snake_case and describe an action clearly, as `search_users`, `create_project` and `get_channel_info` do.

An accepted call to `server.registerTool` has three arguments: a name, a configuration object and an async handler that receives the input parameters. In the guide's quick reference, the configuration looks like this:

```typescript
{
  title: "Tool Display Name",
  description: "What the tool does",
  inputSchema: { param: z.string() },
  outputSchema: { result: z.string() }
}
```

The full requirements go further than this short pattern. Four fields must be given explicitly: `title`, `description`, `inputSchema` and `annotations`. Zod, imported as `z`, is to be used for runtime input validation and type safety, and every parameter and return value needs an explicit type.